The `/client-comms-log` skill in Anthropic's legal-clinic plugin (claude-for-legal repository) does not store substantive legal analysis. Its log is a communication record, described as "facts of contact, not legal strategy." An entry captures things such as the date, direction, medium, participants, a short summary and action items. Analysis of the case lives elsewhere in the clinic's files, namely the intake, memo and status files.